A data analyst at a grocery chain wants his agent to find the same spreadsheet library, at the same version, ready every time a run begins. His first attempt to create a locked-down setup came back with a 400 error.

Claude Managed Agents handles pre-installation through an environment's `config.packages`, which installs packages ahead of time and caches them across sessions. The supported managers are `apt`, `cargo`, `gem`, `go`, `npm` and `pip`, and they run in alphabetical order. Versions can be pinned, as in `pandas==2.2.0` for `pip` or `express@4.18.0` for `npm`.

His error came from the network setting. When an environment uses `limited` networking, `packages` requires `allow_package_managers: true`, and that flag defaults to false. Without it the request returns a 400. Setting the flag to true lets his request with pinned packages go through.